# Three Surfaces, One Set of Plugins: Plugins API, Analytics APIs, and claude.ai

Plugin administration in a Claude Enterprise organization is split across three places, and each job has a home.

| Job | Where it happens |
| --- | --- |
| Inventory plugins; publish plugins and new versions from a pipeline | Plugins API |
| Pick the served version; control who can use a plugin | Plugins API |
| Download plugin files; check a Git marketplace before connecting | Plugins API |
| Find a marketplace ID, look one up, set its default installation setting | Plugins API |
| Report which plugins and skills members use, and how often | Analytics APIs |
| Create, connect, or delete a marketplace | claude.ai |
| Create the Enterprise Admin API key | claude.ai, by the primary owner |

The marketplace row maps to `GET /v1/organizations/plugin_marketplaces`, then `GET` and `POST` on `/v1/organizations/plugin_marketplaces/{marketplace_id}`. The key comes from **Organization settings**, then **API** (https://claude.ai/admin-settings/api-access). It is the organization's property and outlives its creator's tenure, so keep it unshared and out of source control.

The boundaries produce two mismatches worth expecting. Plugins published by Anthropic never appear in the Plugins API inventory, although the Analytics APIs report their usage, so a usage report can name a plugin the inventory lacks. In the other direction, claude.ai lets members and administrators add plugins, so the inventory can hold plugins missing from your pipelines' records.

The Plugins API rows apply only to Claude Enterprise. Claude Platform (Claude Console) organizations cannot use the Plugins API, and neither can organizations with HIPAA readiness enabled.